**I've been experimenting with Managed Agents all afternoon and have a pile of test sessions. What's the Go call to remove one?**

Use `client.Beta.Sessions.Delete` from the Anthropic Go SDK, where Managed Agents sits under the beta namespace. It takes the context, the ID of the session and an empty params struct:

```go
_, err = client.Beta.Sessions.Delete(ctx, session.ID, anthropic.BetaSessionDeleteParams{})
if err != nil {
    panic(err)
}
```

In this code, `session` is the value returned by `client.Beta.Sessions.New`; a stored session ID works in the same position. Take care not to confuse it with two similarly named methods. `client.Beta.Sessions.Resources.Delete` detaches a resource, such as a file, from a session, and `client.Beta.Environments.Delete` removes an environment that no sessions reference.